**I started dictating to Claude Code and realized I was saying nonsense. How do I throw the recording away instead of sending it?**

Press `Esc` or `Ctrl+C`. Either key cancels a voice dictation in the Claude Code CLI instead of finalizing it, on the condition that no panel, question, or permission prompt is open at that moment.

Canceling does three things. Claude Code turns off the microphone, discards the transcript of what you said, and puts the prompt back to the contents it had before the recording began. So if you had typed half a sentence and then started speaking, the typed half is what remains afterward. One exception applies: a prompt that you edited or submitted during the recording stays the way you left it.